**What has to be on the machine**

Henrik prepares the laptops for a weekend coding workshop. The instructor wants students to have Claude produce plans as web pages, and Henrik needs the list of software to set up beforehand.

The instructor's choice is html-plan, a community plugin from the anthropics/claude-plugins-community repository, and its list has one item. The plugin needs `node`, which it uses to pack the plan page into a single file. Its README states "No other dependencies."

Henrik makes sure `node` is present on each laptop alongside the plugin. Students can then run the command, as in `/html-plan add send later to the composer`, and get one HTML page. He also notes that the repository is deprecated, and that plugins installed from its marketplace may stop loading and should be installed again from claude.ai/plugins.